# Troubleshooting an Anthropic Go SDK upgrade in the 1.36 to 1.60 range

These entries cover problems that trace back to specific 1.x releases of the Anthropic Go SDK (anthropic-sdk-go).

**The project no longer builds after moving to 1.47.0 or newer.**
Check the Go toolchain first. Version 1.47.0, released 2026-06-05, began requiring Go 1.24. Update Go on developer machines and build servers. Version 1.46.0 (2026-05-28) was the last feature release before the requirement.

**A Claude model that the code uses shows as deprecated.**
Two releases in this range marked models as deprecated. Version 1.36.0 (2026-04-14) did so for Claude Sonnet 4 and Claude Opus 4, and version 1.47.0 did so for Claude Opus 4.1. An upgrade that crosses 1.47.0 can therefore surface the Go 1.24 requirement and the Claude Opus 4.1 deprecation together.

**Code that branches on the stop reason has no case for `model_context_window_exceeded`.**
A stop reason reports why a response ended. The Go SDK added `model_context_window_exceeded` in version 1.60.0 on 2026-07-23. Upgrade to that release if the SDK is older, then add a branch for the value.

**`Type()` is missing on API errors.**
The `Type()` method, which identifies the kind of API error, was added in version 1.38.0 on 2026-04-23. An earlier SDK does not have it.

**Structured outputs through `Schema any` with auto-parse are unavailable.**
This form of structured outputs shipped in the same release, 1.38.0. Both 1.38.0 features predate the Go 1.24 requirement, so a project can obtain them without crossing 1.47.0. The `model_context_window_exceeded` stop reason came after it.